# Annual terms and the Claude Team plan for scientists

Research groups sometimes qualify for the Claude Team plan for scientists after they have already paid for a year of the standard Claude Team plan. The scientists plan offers verified academic and non-profit groups Standard seats at $0 and Premium seats at $15 per user per month for 12 months, with final pricing confirmed after verification. Bringing that pricing to an existing plan begins with the application flow at claude.ai/labs-verification/attestation, which is where eligibility for the discounted plan is verified.

Two things change when an annually billed Team plan takes the discount before its term has ended. The first is the billing schedule. The plan leaves annual billing and is invoiced monthly from then on, at the discounted rate. The second is the treatment of money already paid. Whatever part of the prepaid term remains unused is recorded as an account credit, meaning a balance on the workspace's billing account rather than a payment returned to the customer.

The two changes work together, since the new monthly invoices are what the credit is spent on. Each future monthly invoice draws on the balance automatically, and this continues until the balance is exhausted.

How quickly that happens depends on what the workspace is charged, and therefore on its mix of seats. A group with Premium seats generates a charge every month, and the credit shrinks accordingly. A group that has only Standard seats generates no seat charge, so its credit stays on the account untouched. If that group later adds Premium seats, a charge appears and the stored credit is applied to it.